**If traces are switched off for an Anthropic telemetry destination, the rest of its configuration survives, right?**

Yes. In the Anthropic Terraform provider's `anthropic_telemetry_destination` data source, `traces.enabled` is a Boolean that says whether the destination, an OTLP/HTTP endpoint for OpenTelemetry spans, receives traces. A destination whose `traces.enabled` is false keeps its other settings. The other fields in the same `traces` attribute are `content_mode`, `endpoint_url` and `max_content_bytes`.

Take care with the name, since the data source also has `state.enabled`. That is a different attribute, nested under `state`, which describes whether the destination receives deliveries. The Boolean `traces.enabled` is read-only here, so the data source only reports its value.